**Q: What do I actually walk away with after a categorization round in `/claude-api hillclimb`, given that nothing in the Claude app gets edited?**

A: You get a count and a work plan. A categorization round sorts the remaining train-split failures by root cause, and it has no content diff. The round's `vN/change.md` holds the bucket counts in its place. The summary reported to you takes the form "N of the remaining M failures aren't artifact gaps", along with what each cluster needs. Work is then dispatched per bucket: more content for artifact gaps, a grader fix for disagreements, a harness repair for infra cases, reorganizing for structural ones. No blanket content round is run against all of them.